# Decision guide: what tasks can do in Claude Desktop on 3P without the virtual machine

Claude Desktop on third-party (3P) runs a virtual machine on the user's device for tasks, in which Claude works with local files and tools. When a device lacks a working virtual machine, the outcome depends on the cause and the app version.

**Is it a Windows device with the legacy `.exe` install?** That install has no virtual machine. Versions before 20.10192.0 run no tasks. Version 20.10192.0 and later run tasks with the limits below. Moving to the `.msix` package lets Claude run shell commands.

**Is it a Windows device where the problem appears only when the virtual machine fails to start?** Examples include virtualization turned off in the firmware and a security policy that blocks the virtual machine. Tasks start in every version, but the shell commands that Claude runs in them fail.

**Is it any other device that can't run the virtual machine?** Version 20.3155.0 is the dividing line.

- Before it, no tasks run. With Unified Claude on, a message sent from the home screen starts a Chat conversation instead.
- From it onward, tasks run with the limits below. After the update, scheduled tasks the user already has begin running at their next scheduled time. Runs missed before the update are skipped, and a one-time task whose time has passed is turned off.

## The limits

| Capability | Without the virtual machine |
| - | - |
| Shell commands | Claude can't run them in a task |
| Word, Excel, PowerPoint, PDF | Claude can't create them in a task |
| Markdown, HTML, CSV | Claude writes these instead |